**Agent loop (Claude Agent SDK)**

The agent loop is the process by which Claude plans, calls tools, and decides when a task is done. In the Claude Agent SDK, it is the same loop that powers Claude Code, and it is programmable in Python and TypeScript. This differs from calling the Claude API through the Client SDK, where the developer either writes the tool loop or lets the Client SDK's beta tool runner drive it.